Ingrid runs an online yarn shop, and her platform does not track some of the figures she would like her back-office assistant to report. She worries that it will show a zero and she will read that as a real result.

The `/scaffold-commerce-agent` command in the commerce-builder plugin (repository anthropics/commerce-agents) tells Claude to write the backend so that each figure the platform lacks is returned as `None` with a `note`, never zero. Alerts and issues get similar treatment when the platform has no object for them: they are derived from stock and orders, or returned empty with a `note`.

Gaps that affect Ingrid's whole store go in a `limitations` list of `DataLimitation` entries in `get_merchant_context`. Each of these decisions also lands in the decision record, the section of the project's `CLAUDE.md` that holds the plan.